**Postmortem: a Claude API coding agent stopped reusing its prompt cache**

*Symptom.* Requests kept succeeding after a release, but `cache_read_input_tokens` collapsed and the bill rose. Prompt caching on the Claude API reuses work only while the start of the prompt matches an earlier request byte for byte. Two reviewers had approved the release without spotting a problem.

*Investigation.* The team captured the complete JSON bodies of several back-to-back requests and compared each one with its successor. New material at the tail was ignored, since a conversation gains a turn with every call. The test was whether request N survived intact as the opening of request N+1.

The first diff pointed at `cache_control`, which was a false lead. That marker advances with the conversation, so it differs in every adjacent pair, and blocks that carried it earlier still hit the cache. With the markers removed from both bodies, the earliest remaining mismatch within the shared region marked where invalidation began.

*Cause.* The release added a per-turn reminder that was injected into one request and deleted from the next. Each deletion altered history that had already been cached.

*Fix.* The reminder is now a text block placed after the `tool_result` blocks in the user message. Earlier copies stay in the transcript permanently, so the prefix only grows.

*Follow-up.* Payload comparison is now part of the runbook. It exposes a family of defects that reading code tends to miss: serialization that isn't deterministic, a library that shuffles keys or fields, and a value that holds steady within a single request but differs between requests.